An agency may already keep its people in groups in an identity provider and want those groups to decide which Claude for Government organization each person joins, along with their seat tier and role. Claude for Government can import the users and groups from the provider so that administrators route groups to organizations first and map them to tiers and roles afterward. The feature that does the importing is SCIM provisioning, which also goes by the name directory sync. An agency is not required to use it.